# Runbook: the secret store rejects writes after a Linked billing refresh

**System:** a service that renews Linked billing customers' OAuth tokens with Anthropic's Python `refresh_connection()` sample (Claude Platform OAuth, beta).

**Alert:** `RefreshOnHoldError` with the text "The refresh succeeded, but the new tokens could not be saved."

**State of the record.** Before contacting `auth.claude.com`, the function saved a copy made by `replace(tokens, on_hold=True, hold_reason="lost")`. Since `dataclasses.replace` leaves the original object untouched, saving that original back lifts the hold, and the sample does so when the first request cannot connect or is refused with the token intact. The only other release is writing fresh `ConnectionTokens`, where `on_hold` defaults to False and `hold_reason` to None. Here that write failed, so the hold remains.

**What was already tried.** Only the write is retried, five times, pausing 1, 2, 4 and 8 seconds:

```python
for attempt in range(5):
    try:
        save_tokens(connection_id, tokens)
        return tokens.access_token, tokens.expires_at
    except OSError:  # your secret store's error type
        if attempt < 4:
            time.sleep(2**attempt)
```

**Steps.**

1. Do not refresh this customer. The stored refresh token has been replaced, and sending it after 30 seconds ends the connection.
2. Take the new pair from the error's `new_tokens` attribute.
3. Once the store accepts writes, pass that object to `save_tokens()`. The hold clears with it.

**Follow-up checks.**

- Replace `OSError` with the exception your store's client raises. `save_tokens()` and `load_tokens()` ship as stubs raising `NotImplementedError`, so the error type depends on what you wrote.
- Do not expect tokens in a printed `ConnectionTokens`: `field(repr=False)` hides both.
- With multiple replicas, confirm that a shared lock exists. The per-connection `threading.Lock` guards a single process.